TRY, the Norwegian advertising and marketing group, applies Claude Enterprise to digital and technical work. Anthropic's case study lists code debugging and optimization, technical documentation creation, UX (user experience) writing and digital content, and data analysis and visualization narratives. A separate area is knowledge management, where TRY uses Claude for internal knowledge libraries, training material, process documentation and improvement, and research synthesis and sharing.